**Q: Without prefill on newer Claude models, how do I get dependable JSON from the Messages API? One field also has to be one of three labels.**

Use structured outputs, set through `output_config.format` on the request. They make the response follow a schema that you supply, and they are the replacement for a prefill (a final `assistant` message you write for Claude to continue) when schema-conforming JSON is the goal. End `messages` with a `user` message.

For the label field, put an `enum` in the schema, which restricts the value to your fixed options. One exception applies: on Claude 5.5 and earlier models, the restriction doesn't extend to capitalization.

Don't combine the two techniques on older models. On Claude 4.5 and earlier, a prefill sent together with `output_config.format` returns a 400 error.